For months, the maker of a spreadsheet-cleaning tool has kept a side account with Anthropic purely to try new capabilities, while production traffic goes through Amazon Bedrock because the company buys through AWS. Prototypes get built, then wait until Bedrock offers the same thing.

Claude Platform on AWS narrows that gap. It provides the full Anthropic platform through an AWS account: the Messages API, Agent Skills, code execution, and beta features. Features typically become available the same day as on the Claude API, although some feature limitations apply, so the developer should check each capability the tool depends on before moving.

The waiting has a simple cause. Both Amazon Bedrock offerings, `bedrock-mantle` and `bedrock-runtime`, follow the Amazon Bedrock release schedule. On Claude Platform on AWS, the developer turns on a beta feature by sending its `anthropic-beta` header.